Grace maintains a client for a property-management firm that pulls lease templates from a server. Her parser treats every non-error reply as file contents and reaches straight for `result.contents`. A reviewer asks whether success always has that shape.

It does not. In the Model Context Protocol (MCP) 2026-07-28 schema, the successful response to `resources/read`, the request for one resource URI, is a `ReadResourceResultResponse`:

```ts
interface ReadResourceResultResponse {
  jsonrpc: "2.0";
  id: RequestId;
  result: InputRequiredResult | ReadResourceResult;
}
```

The `result` is either an `InputRequiredResult` or a `ReadResourceResult`, so Grace needs a branch for each. A `ReadResourceResult` holds the `contents` array along with `resultType`, a string that lets the client determine how to parse the result. If a server on an earlier protocol version omits `resultType`, the client MUST treat it as `"complete"`.